On his first morning with a new laptop, Tomás, a data engineer, types `claude` in his terminal and no session comes up. A teammate messages him, "Just run slash doctor," but there is no Claude Code prompt in which to type it.

The teammate's advice applies to a session that is already running: `/doctor` is an in-session command of Claude Code that checks the installation, settings, extensions, and context usage. When the `claude` command won't start at all, the diagnosis has to come from outside, so Tomás runs the shell form instead:

```bash
claude doctor
```

He enters this at his ordinary shell prompt, with a space and no slash. The choice between the two depends on whether a session opens: use `/doctor` inside Claude Code when it runs, and `claude doctor` from the shell when it doesn't.